# Worked example: counting a role's product features with Terraform

An administrator wants to know which product features an RBAC role can reach, and uses `anthropic_beta_rbac_role_permissions`, a data source in the public-beta Anthropic Terraform provider (`anthropics/anthropic`) that lists a role's permissions. Its only required argument is the role's ID, the String `rbac_role_id`. The administrator wants the whole list, so `max_items` is set to 0, which fetches all items just as leaving it unset would; a positive number would cap the count.

```hcl
variable "role_id" {
  type = string
}

data "anthropic_beta_rbac_role_permissions" "review" {
  rbac_role_id = var.role_id
  max_items    = 0
}
```

Suppose the result contains one `organization` row, with the action `capability_access_all`, and no row for the product-feature entitlement `chat`. A script that searches for `chat` by name would conclude that the role lacks it. That conclusion is wrong, and it is the error that the provider's documentation warns about: a blanket row has to be treated as granting every product-feature entitlement it covers, or the role's effective access is under-reported.

Read correctly, the row yields three findings:

1. The role has `chat` and every other product-feature entitlement, with one exception.
2. The role lacks `inference_hooks_inspection`, which is held only through a row of its own, and no such row is present.
3. The row confers no model-access entitlements.

Had the action been `capability_access_all_ga`, the role would hold only the part of that set that is for stable features, as it stands at permission-check time. Model-access entitlements would again be left out.